**Building the EFS roles without the template's stack, and I can't find the permissions for `transcripts` and `review`. Where are they, and what do I substitute?**

Look for `TranscriptsRolePolicy` and `ReviewRolePolicy` in your CloudFormation template, which hold those two roles' permissions. For Enterprise Frontier Safeguards (EFS, in beta) customer-owned storage on Amazon S3, each hand-built IAM role takes its whole trust policy and its permissions from that template.

Adjust each copy in two ways. In the trust policy, set the external ID to the value that **Your own tooling** shows in the Claude Console's **Create in AWS** step, and change nothing else. In the permissions, replace the template's references with your own values, including your region and your KMS key's ARN. Compare the results with the template yourself, because **Test setup** reads neither part.